**Q: I keep mixing up two labels on invalidity charts from Anthropic's litigation-legal `/claim-chart` skill. What separates `anticipation` from `obviousness-combination`?**

A: The difference is whether one reference does the job alone. The skill defines `anticipation` as every claim element appearing in a single reference, arranged as claimed, and it cites *Net MoneyIN, Inc. v. VeriSign, Inc.*, 545 F.3d 1359 (Fed. Cir. 2008). It uses `obviousness-combination` where a secondary reference supplies the element that is missing. That label comes with a further requirement: a motivation to combine the references, under *KSR Int'l Co. v. Teleflex Inc.*, 550 U.S. 398 (2007). Both labels are limited to invalidity charts, where claim elements are mapped against prior art.